A small gap between two models on a public benchmark may come from infrastructure noise rather than a real difference in performance, and advanced models are beginning to saturate many benchmarks. For those reasons, benchmark margins cannot give the whole picture at current capability levels, though public benchmarks remain a useful place to begin understanding capabilities. That is Anthropic's position in its article "How to evaluate new models."